Before approving a new malware analysis assistant, the engineering director at an antivirus vendor asks her developer for written evidence of how the underlying model was tested for safety. The assistant uses Claude Mythos 5, which the company can access as an organization verified through Anthropic's verification programs. The developer searches for a report devoted to that model alone and wonders whether he is using the wrong title.

The document he needs is the system card, where Anthropic documents the safety evaluations for Claude Mythos 5. It is a shared document that also covers Claude Fable 5, published at https://www.anthropic.com/claude-fable-5-mythos-5-system-card.

Seeing both names in the address is expected. Claude Mythos 5 is the same model as Claude Fable 5, offered for defensive cybersecurity work, with the same specifications and pricing. He sends the director that link, noting that the Claude Mythos 5 evaluations appear in the joint card.